SEP-2085, the Model Context Protocol proposal on governance succession and amendment created on 2025-12-05, has no direct security implications. It does note an indirect benefit: clear procedures for replacing a Lead Maintainer ensure continuous responsible stewardship of the project, and that stewardship includes security-related decisions. SEP-2085 is a Process SEP in Final status, preserved as a historical record of the accepted design, so it does not reflect changes made after finalization.